A touring theater company's production hub stores script PDFs, typed cue notes, set photos and ticket-sales datasets, and its developer hoped one message format would hand any of them to Claude. The Claude Files API stores each upload once under a `file_id`, but the Messages API content block that carries the ID depends on the file's type.

| File | MIME type | Block |
| --- | --- | --- |
| Script PDF | `application/pdf` | `document` |
| Cue notes | `text/plain` | `document` |
| Set photo | `image/jpeg`, `image/png`, `image/gif`, `image/webp` | `image` |
| Ticket dataset, other files | Varies | `container_upload` |

PDFs in a `document` block serve text analysis and document processing, and plain text serves text analysis and processing. A `container_upload` block passes the file to the code execution tool for data analysis or visualization. A `file_id` reference works on any model that supports the given file type.